Treating a remote session's creation timestamp as the time of a scheduled run can give the wrong answer in the Claude Enterprise Compliance API. For instance, a session with `created_at` of `2026-06-28T09:15:22Z` keeps that value if scheduled work resumes in it days later, and its `scheduled_task_id` stays the same too. This happens because not every run opens a fresh session: a Cowork scheduled task run may continue a session that already exists.